**Testing a plugin partway through a conversation**

To evaluate how a Claude Code plugin handles a follow-up message, a test case can resume an earlier conversation. Store the transcript in `.jsonl` format, and the case's prompt is then delivered as the user turn that comes after it. One default changes for such cases: if you give `claude plugin eval` a path as its target, no runs without the plugin are made, so there is no baseline score to compare against. The transcript is declared under `context.history_file` in `case.yaml`, in Claude Code v2.1.269 or later.

```yaml
schema_version: "1.1"
name: resume-review
context:
  history_file: earlier-session.jsonl
```